Orders, shipments and device logs stay identical from one run to the next in the Tamberwick Home support-desk example of Anthropic's single-agent-loop-kit. The reason lies in how the example's backend is built: it is deterministic and held in memory. That backend is the Python file `app/backend.py`, located inside `examples/support-desk` in the GitHub repository.